`/mnt/memory/<store-name>/` is a directory in the Claude Managed Agents session container, and there is one for every attached memory store (public beta, small text documents that persist between sessions). The agent works in it with the standard file tools: `bash`, `read`, `write`, `edit`, `glob` and `grep`. Managed Agents provides no dedicated memory tools. Whether the agent may change files there is governed by the `access` value chosen when the store was attached.